Letting Claude work with a company's live accounting books while a person keeps the final say over what gets posted is the job of the Taokeh connector. Claude reads the books and files drafts, the approval happens in Taokeh, and no entry posts on its own. Each link covers a single Taokeh company. The connector appears in the Claude marketplace and serves users of Taokeh, Malaysian small-business accounting software.